`ANTHROPIC_LOG` controls whether the Anthropic Python SDK, the `anthropic` package for calling the Claude API, produces logs. Giving this environment variable the value `debug` enables SDK logging, and so does the value `info`. Once it is enabled, the SDK emits its records through `logging`, the module in Python's standard library.

```bash
export ANTHROPIC_LOG=info
```